Scheduled deployments in Claude Managed Agents give a developer's own agents run-on-a-schedule behavior, the same behavior that routines provide in Claude Code. Anthropic points to them for people who are building cloud-hosted agents on the Claude Platform rather than automating Claude Code. A routine, for comparison, is a Claude Code automation configured once with a prompt, repo and connectors.